**Conditions too loose for a Claude API federation rule**

Three setups fail to meet the minimum for a federation rule in the Claude API: checking only the `audience`, using a `subject_prefix` that is just a wildcard such as `*`, and relying on a `claims` entry for `iss` whose value is the issuer's own `issuer_url`. A rule needs a real `subject_prefix`, a `claims` map or a `condition`, one of them at minimum. When several are filled in, the verified JWT has to pass all of them. These matchers live in the rule's `match` object.